Following how customer issues trend over time, narrowing feedback by its metadata, and bringing in both the themes and the anecdotes from customer feedback are tasks that one Claude marketplace plugin says it handles. That plugin is Unwrap, whose listing reads: "Pull in customer feedback themes and anecdotes, filter by metadata and analyze trends with issues over time."